`mail.host`, `mail.from` and `mail.recipients` are the three required email settings of a self-hosted Claude Managed Agents server. They name the SMTP server, the sender address and the addresses that get alerts, and none has a default. Once any `mail` setting other than the password is set, the server doesn't start unless all three are present.

```yaml
mail:
  host: smtp.example.com
  from: cma-server@example.com
  recipients:
    - alerts@example.com
```